**`isDesktopExtensionEnabled` and `isDesktopExtensionSignatureRequired`**

`isDesktopExtensionEnabled` is the managed-configuration key named "Allow desktop extensions" in Claude Desktop on 3P, the third-party deployment of the desktop app. Its companion, `isDesktopExtensionSignatureRequired`, is named "Require signed extensions". Both are listed in the Connectors category. They work with the Admin Console, and like other keys they can be placed in an MDM profile or the local configuration file, or returned from a bootstrap server, unless a label on the key says otherwise.